**The removed # shortcut for memory**

The # shortcut was Claude Code's quick way to make a memory entry. It was removed in version 2.0.70, released December 15, 2025. The replacement offered with that release was to tell Claude to edit your CLAUDE.md file, in place of typing the shortcut.